**Q: I keep a reference to my `mcpServers` object and add an entry to it after calling `query()`. The session never sees the new server. What am I missing?**

The session works from a copy. Version 0.3.349 of the Claude Agent SDK for TypeScript changed `query()`, `startup()` and `prewarm()` to copy the options that a session is sent, such as `mcpServers`, `agents`, settings and tool lists. Later changes to those objects are not sent.

Finish building the objects before you make the call. This applies equally to `startup()` and `prewarm()`: editing `agents`, settings or a tool list after either call leaves what the session receives unchanged.